Priya maintains a set of internal helper functions that she exposes to Claude, and every time she rewrites one she pastes test questions into a script by hand and eyeballs the answers. She wants a single call that takes her question file and her function definitions and hands back something readable.

The Claude Cookbook "Tool evaluation" notebook (Python, published September 10, 2025) defines that entry point:

```python
def run_evaluation(eval_path: str, tools: list[dict[str, Any]]) -> str:
```

The first argument, `eval_path`, points to an XML evaluation file holding the tasks, each a prompt paired with an expected response. The second, `tools`, is the list of tool definitions that the model may call. The function runs every task against those tools and returns one formatted report as a string, which Priya can print or save for comparison after her next rewrite.